**Controlling what each teacher can use in Claude for Teachers**

A school IT admin may want different teachers to have different access to Claude's features, models, or connectors. In a Claude for Teachers organization set up by a US K-12 school or district, access at the level of each teacher is controlled by the role that teacher is assigned. To manage who belongs to the organization and to give members their roles, the admin opens Organization settings, where the standard Enterprise admin controls are located.